A wedding-venue developer's first watcher script treats every event from a menu-drafting agent alike. It prints blank lines, gives up on the first failure, and otherwise never knows when to stop.

The `ant` CLI's interactive loop for Managed Agents sessions (`ant` 2.14.1 or later, with `jq`) sorts events into three branches. Each `$event` is one line from `ant beta:sessions:events stream`, shaped by `--transform '{type,text:content.#(type=="text").text,err:error.message}' --format jsonl`.

```sh
case $(jq -r .type <<<"$event") in
  session.status_idle|session.status_terminated) break ;;
  session.error) printf '\n[Error: %s]\n' "$(jq -r '.err // "unknown"' <<<"$event")" ;;
  agent.message) jq -r '.text // empty' <<<"$event" ;;
esac
```

Either status event breaks out of the loop. A `session.error` prints `.err`, or `unknown` when that is missing, and reading continues because the session may retry. An `agent.message` prints `.text`, or nothing when there is none. The first idle event ends the loop even if the session is waiting for an approval.